**Our self-hosted Claude Managed Agents server sits on a Compute Engine VM. I assume the attached service account can call Claude as is?**

The server can pick up that account, but it isn't ready by default of being attached. With `inference.provider: vertex`, calls to Claude Models on Google Cloud (Google managed) use Google Application Default Credentials. Those come from the file named in `GOOGLE_APPLICATION_CREDENTIALS`, or from the service account that Compute Engine, Cloud Run, or GKE attaches.

Three things have to be true:

1. The identity holds the `roles/aiplatform.user` role on the project.
2. The project has the `aiplatform.googleapis.com` API enabled.
3. The project has the Claude models you use enabled.

The project in question is the one set in `inference.project_id`.